Two of the three channels in the Zoom plugin's Contact Center iOS examples are identified by an entry ID, and the third by an API key. Chat uses `entryId = chatEntryId` and video uses `entryId = videoEntryId`, while scheduled callback uses `apiKey = callbackApiKey` and sets no `entryId`. The channel itself is named by `sdkType`, which takes `.chat`, `.video` or `.scheduledCallback`.

```swift
let item = ZoomCCItem()
item.sdkType = .chat
item.entryId = chatEntryId
```

In every case these values are set on a newly created `ZoomCCItem()`.